**Does my hook need different parsing for PowerShell calls?**

*I already parse Bash input in a Claude Code PreToolUse hook. I assume PowerShell uses its own field names, so I'll need a second code path?*

The field names are the same. For the PowerShell tool, which executes PowerShell commands, the `tool_input` that a PreToolUse hook receives before the call is processed matches the Bash tool:

```json
"tool_input": {
  "command": "Get-ChildItem -Recurse",
  "description": "List files recursively",
  "timeout": 120000,
  "run_in_background": false
}
```

`command` is the PowerShell command string, `description` is optional text about what it does, `timeout` is an optional number of milliseconds, and `run_in_background` is a boolean for background execution. The tool's availability depends on the platform. Make sure the hook matches `Bash|PowerShell` so it fires for both tools.